**Webhook subscriptions and sessions awaiting input**

A webhook subscription gives your application a notification when a Claude Managed Agents (beta) session pauses for input. One reason for such a pause is a tool call whose `evaluated_permission` is `ask`, which waits until you send a `user.tool_confirmation` that allows or denies it. Receiving events from the session event stream is the other way to learn about these calls.